A process tracker for a sell-side M&A deal grows out of a simple log that notes each recipient of a process letter and when the letter was received. Keeping that log is one of the notes that close process-letter, the skill for drafting process letters and bid instructions in the Investment Banking plugin of Anthropic's GitHub repository anthropics/financial-services.